**`stream.updateSharedVideoQuality` (Zoom Video SDK for Web)**

`updateSharedVideoQuality` updates the quality of shared video in the Zoom Video SDK for Web. It is called on the media stream, the `stream` object returned by `client.getMediaStream()`, it is awaited, and it takes a `VideoQuality` value as its argument. The screen-share guide in the partner-built Zoom plugin (anthropics/knowledge-work-plugins) lists it among the share quality optimization calls and uses `VideoQuality.Video_720P` as the example value.

```javascript
await stream.updateSharedVideoQuality(VideoQuality.Video_720P);
```